An engineer adds an option meant to work across the `ant` CLI's commands, and his test passes it in one position only, after the subcommand. In the same patch he fills in a fixed-value field on a request struct that the Go SDK's documentation says can be left out.

The repository-specific rules in `REVIEW.md` of anthropics/anthropic-cli, under "This repository's own rules", flag both as Important. A new or changed global flag is reported when its tests do not set it both before and after the subcommand. A constant field such as `Type`, set on a Go SDK param struct, is reported when the SDK's doc comment says the field can be elided, meaning omitted.

He adds a test that places the flag before the subcommand, and he removes the `Type` assignment after confirming what the doc comment says.